A researcher wrote a Claude Code mod whose `settings.read` hook returns a value for one setting. The key is neither a permission rule nor `env`, but a different value keeps winning. She has searched the debug log for `settings.read` and found no skipped hook, no bypass and no refusal.

When no log line explains the key, the next suspects are the mods that run before hers. She checks each of them for its own `settings.read` hook that changes the same key. If she finds one, she turns that mod off, or, if her organization deployed it, asks her administrator to do so. If none of the earlier mods has a hook that changes the key, she stops trying to set it from the mod and puts it in a settings file.